"Why did my config fixer stop working?" asks a developer whose DevOps helper lets Claude open and patch YAML files. The helper was written for Claude Opus 4.1, includes a button that reverts Claude's last change, and has just been switched to Claude Opus 5.6.

File viewing and patching here go through the text editor tool, and Claude Opus 5.6 accepts a single version of it: `text_editor_20250728`. The tool's name changes along with its type, to `str_replace_based_edit_tool`. In Python:

```python
# Before
tools = [{"type": "text_editor_20250124", "name": "str_replace_editor"}]

# After
tools = [{"type": "text_editor_20250728", "name": "str_replace_based_edit_tool"}]
```

One more cleanup belongs to the same migration. Any code that uses the `undo_edit` command has to be removed, so the developer searches the helper, revert button included, for that command and deletes the handling.